**Scoring whether Claude's Python output has valid syntax**

Python code from Claude can be tested for valid syntax by trying to build an abstract syntax tree from it. The built-in `ast` module does this through `ast.parse()`. A code grader written in Python awards 10 points if the tree is built and 0 points if `SyntaxError` is caught. For code-based grading in a prompt evaluation, the helper that does this is `validate_python`.

```python
import ast

def validate_python(text):
    try:
        ast.parse(text.strip())
        return 10
    except SyntaxError:
        return 0
```